**Subagents in Claude Code**

Subagents are delegated workers that live inside a single Claude Code session. Each one carries out a side task in its own context and then returns a summary to the conversation that spawned it. They fit when Claude should both delegate the work and collect the results within one conversation. They also fit when the side task would otherwise flood the main conversation with search results, logs, or file contents that you won't reference again.